Does a forward proxy intercept TLS on the network where your Claude Enterprise MCP tunnel client runs? The answer settles what to do after the client's `doctor` diagnostic command reports a TLS failure. A no sends you to the firewall. A yes means the remedy is the one listed for the error message `certificate signed by unknown authority`.